Teams across a company keep proposing new ways to use AI, and each idea lands on the desk of one attorney. She needs to sort the proposals quickly, and for one of them she has been asked to write a full assessment of its impact.

Anthropic's Claude for Legal repository includes an `ai-governance-legal` plugin with an agent for each step. The AI Use Case Triager classifies proposed AI use cases against the user's registry. The AI Impact Assessor runs an AIA (AI impact assessment) across the regimes in scope.

```
/ai-governance-legal:use-case-triage
/ai-governance-legal:aia-generation
```

She uses the first command to sort incoming proposals and the second for the assessment. The results help her own analysis. They are drafts for attorney review and do not represent Anthropic's legal positions.